**Common Zoom Phone call handling subsettings**

Subsettings are the named parts of a Zoom Phone extension's call handling settings. The phone skill reference in the Zoom Plugin, a partner-built Claude plugin for Zoom integrations, lists four of them as common:

```
custom_hours
holiday
call_handling
call_forwarding
```

Of the four, only `call_forwarding` carries a note in the reference, which marks it as user-focused. The list is presented as the common subsettings, with no claim that it is complete.